`/ramp`, the student onboarding skill in the legal-clinic plugin of Anthropic's claude-for-legal repository, does not replace the professor's orientation. The skill states the division of labor itself: it covers procedures and tools, while the professor covers "judgment, strategy, and the things you only learn by watching someone good do it." This is the first limit that the skill lists under what it does not do.